**Protection against removing a Claude Tag channel that is in use**

So that a Slack channel in use is not removed from Claude Tag by mistake, Anthropic's beta Organization API requires `enabled` to be set to `false` on the channel before removal. The value that counts is the resolved one, which a read with `include_inherited=true` returns. For as long as it is `true`, this Remove Slack Channel request is refused:

```
DELETE /v1/organizations/claude_tag/slack_channels/{id}
```

The response has status 400, and its `error.details.error_code` is `slack_channel_enabled`.